Long-prompt prices are the higher rates that Claude Haiku 5.5 applies to prompts of more than 100,000 tokens: $0.50 USD per million input tokens and $2.50 USD per million output tokens. A prompt of exactly 100,000 tokens, or anything shorter, is billed at $0.10 USD per million input tokens and $0.50 USD per million output tokens. The prompt's length decides both rates, so the output price rises along with the input price.